**Case study: a product launch kit built in Claude Enterprise with CMEK**

A marketing team prepared a launch kit after its organization added a customer-managed encryption key (CMEK) to Claude Enterprise and the key took effect.

The team started by attaching a product brief to a project and screenshots to a chat. Both kinds of attachment are encrypted with the organization's key. So is work done through Cowork in Claude Desktop, Office agents such as Claude for Outlook, and Claude Science (beta). Backups and snapshots inherit the key. Security posture attestations are only partly covered: the comments use the key, and the rest of each attestation doesn't.

Next came a deck in Claude Slides and a budget in Claude Sheets. Artifact content in conversations and the **Artifacts** tab falls under the key, and that covers Claude Design, Slides, Docs, Data, Motion, Sheets, Whiteboards, and design systems (beta). The team planned to send the deck to an outside agency as a public link, but CMEK limits artifact sharing to the organization itself.

One designer had older mockups from the standalone Claude Design app at claude.ai/design. That app is retired, and its data might not be encrypted under the organization's key. New Claude Design work in a conversation or the **Artifacts** tab is.

Design systems and Claude Science are beta features that the key does cover, but the team couldn't generalize from them. Beta and research preview features might not be covered by CMEK and can break in CMEK organizations. The list of features that turn off or change isn't exhaustive, and a team should review it together before setting up CMEK.